After twenty minutes of explaining her game's inventory rules to an agent, Hana watched it produce a rewrite that she didn't want. She would like her source files back as they were, but she worries that rolling back will also erase the discussion and force her to explain everything again.

With file checkpointing in the Claude Agent SDK, it won't. The feature backs up files before the Write, Edit, or NotebookEdit tools modify them, and a rewind acts on the disk only. Calling `rewind_files()` in Python, or `rewindFiles()` in TypeScript, puts the files back to an earlier state and does not rewind the conversation itself. The history and context stay intact after the call.

Hana keeps her explanation of the inventory rules. The conversation also still contains the rejected rewrite, even though the files no longer reflect it.